A deprecated key such as `temperature`, `top_p`, `top_k` or `output_format` can be flagged by a type checker in the Anthropic Python SDK v1 and still be sent along when the program runs. This happens in one place: the keys are gone from the definition of the per-request `params` used for batch creation, but the SDK forwards them anyway. The method in question is `messages.batches.create()`.